`max_uses` sets a ceiling on how many fetches the web fetch tool performs in a turn, which makes it one of the measures to consider when data exfiltration is a concern. The ceiling has an exception tied to Resumable Messages, a beta feature of Claude Platform: a turn resumed with a resumption token can exceed `max_uses`. The parameter is not part of web fetch in the Managed Agents toolset.